The `mcp_servers` field in an `agent_with_overrides` object, which adjusts an agent for a single Claude Managed Agents session, can be cleared only when nothing still points at those servers. Clearing it returns a 400 error if the session's effective `tools` contains an `mcp_toolset` that references one of the agent's servers. To avoid the error, override `tools` in the same request with a list that drops those entries, and clear `mcp_servers` alongside it.